Routine inquiries from product partners once needed a human specialist at Lotte Homeshopping, a Korean home shopping company. According to Anthropic's case study, an AI assistant now handles them and is available 24/7. The same system automatically analyzes and interprets guidance documents and test reports, and it keeps quality assurance (QA) guidelines and responses consistent in every partner interaction. Claude powers these functions, and the assistant is called Moni.